**We want the agent loop and the storage on our own infrastructure as well, not just the shell commands. Which Claude Managed Agents option covers that?**

Pick Self-hosted Claude Managed Agents. That option puts the whole Managed Agents service on your infrastructure, and you host four parts of it: the API, the agent loop, the storage and the sandboxes.

Don't confuse it with self-hosted sandboxes, which have a similar name and a much smaller scope. A self-hosted sandbox is a place on your infrastructure where the agent's tool calls execute, and with it Claude still runs on Anthropic's side. Since your list includes the loop and the storage, sandboxes alone would fall short of what you described.